At the Claude API's Scale usage tier, 10,000,000 input tokens and 2,000,000 output tokens per minute is the common token ceiling. Build allows 5,000,000 input and 1,000,000 output, and Start allows 2,000,000 input and 400,000 output. These ITPM and OTPM values hold for every Opus, Sonnet, and Haiku row: Claude Opus 5.6/5.5, Opus 5, Opus 4.x (Opus 4.5 through 4.8), Sonnet 5.6/5.5, Sonnet 5, Sonnet 4.6, Haiku 5.5, and Haiku 4.5.